**Briefing: Who Is Shipping on Claude Managed Agents**

Anthropic's Applied AI team reports that customers across industries already have agents in production on Claude Managed Agents, its suite of APIs that combines a tuned agent harness with production infrastructure. The five examples below are as Anthropic describes them.

**Notion.** Notion's Custom Agents run on Managed Agents. A team assigns work to Claude directly from a task board. Claude gathers the docs, meeting notes, and connected data surrounding the task, and the finished code, decks, and sites are returned to the workspace for review. Dozens of tasks run in parallel. Notion's own team has described an early prototype that turned roughly twelve hours of work into twenty minutes.

**Rakuten.** The company used the service to ship specialist agents in four areas: product, sales, marketing, and finance. Each one was live within about a week.

**Sentry.** Seer, Sentry's debugging agent, was paired with a Claude agent that writes the patch and opens the PR. One engineer built it, in weeks instead of months.

**Asana.** It built AI Teammates, which pick up tasks inside projects.

**Atlassian.** It placed developer agents into Jira workflows.

The time figures measure different things. Rakuten's week and Sentry's weeks refer to how long it took to build or launch an agent. Notion's twenty minutes refers to how long a piece of work took, and it comes from an early prototype.